# Load testing in the MCP Inspector

The MCP Inspector, a tool for connecting to and exercising Model Context Protocol servers, can put a server under load. It takes one of its own connections and calls the server over it repeatedly and concurrently. The target is either a single tool or a scenario, which is a weighted mix of tools, resources and prompts. The purpose is to observe how the server behaves under concurrent or sustained traffic without writing a separate script that reproduces the connection's transport, headers and OAuth. Each run finishes with one summary of latency and error rate.

Three front ends offer the feature, and all three drive the same engine. A setting, its default and a summary field therefore mean the same thing wherever the run began. What differs is how a run starts:

| Front end | Starting a run |
| - | - |
| Web client | Choose the **Load test** button on a tool, on the Tools screen. |
| CLI | Pass `--method tools/call --load`. The CLI connects, runs the test and disconnects. |
| mcpdo | Issue `tools/call --load` against a connection that is already open. The run executes inside the mcpdo daemon. |

On the command line, `--load` is the switch that turns a single tool call into a load test. It requires `--method tools/call` together with `--tool-name <name>`, and a scenario can take the place of the tool name. The many tuning flags whose names begin with `--load-`, such as `--load-concurrency` and `--load-duration`, all require `--load` to be present in the same command.